There are several ways into a background session from Claude Code agent view (`claude agents`, research preview). For a quick check without entering the conversation, toggle the peek panel with `Space`. To enter the full conversation of the highlighted row, which is called attaching, press `→` or `Enter`. To jump to one of the sessions numbered 1–9 in the focused session's directory, use `Alt+1` to `Alt+9`. Starting a new session and landing in it at once takes `Ctrl+Enter`, which depends on the terminal: press `?` for the shortcut overlay and confirm that it lists `ctrl+enter to start and open`.